Test accounts that each carry an exact age, such as under 13 or a teenager's age, or a country, can be used to check the rules of an app that depend on who the user is. Those rules include an age gate, parental consent, content limited to 18+ or 21+, and country rules. In the Claude marketplace plugin Proxy Mail QA, the skill that tests them with such accounts is `age-and-region-testing`.